A data engineer at a regional newspaper is writing her first agent definition in Terraform. She knows which Claude model she wants but is unsure which model settings she must fill in and which she can skip.

The `anthropic_beta_agent` resource in the Anthropic Terraform provider (public beta) takes a `model` block for each Claude Managed Agents agent. Only one field in it is required: `id`, the model that powers the agent, for example `claude-opus-5-5`.

```terraform
model = { id = "claude-opus-5-5" }
```

Three further fields are optional. `effort` sets how hard Claude works on each inference call, and on create it falls to the per-model default when omitted. `inference_geo` sets the geographic region for model inference, with the workspace's default used when it is unset. `speed` sets the inference speed mode and defaults to `standard`. She can start with `id` alone.